A chosen binding site, reported within a few minutes, is the first result that a user should expect after pasting the design brief into Claude Code on their own GPU machine. To get there, Claude reads `TOOLS.md` (the user's notes on calling each tool) along with the target's structure files. The reference controls go through the screen next, and only afterwards do the first batches of candidate generation begin. Supervision is not needed, though a question from Claude should get a reply. This order of events is described for Route A in the Binder Gauntlet guide, which accompanies the binder-gauntlet skill in anthropics/life-sciences.